# How to add organization rules to the Auto mode classifier in Claude Desktop on 3P

In Auto mode, a safety classifier checks Claude's actions and blocks risky ones. The `autoModeRules` key lets you describe what your organization trusts and add your own allow and block rules. It accepts the value of Claude Code's `autoMode` settings and reaches tasks and Code sessions, SSH-hosted Code sessions included, but not a `claude` command run in a terminal or in a session's shell.

**1. Write the value.** This one describes an internal service, allows one kind of action and blocks another:

```json
{
  "autoModeRules": {
    "environment": [
      "$defaults",
      "Key internal services: the ticket tracker at tickets.example.corp"
    ],
    "allow": [
      "$defaults",
      "Creating and updating tickets in the ticket tracker is allowed: routine support work"
    ],
    "hard_deny": [
      "$defaults",
      "Never publish a package"
    ]
  }
}
```

Put `"$defaults"` first in every list so that the built-in rules stay. An `environment`, `allow` or `hard_deny` list that lacks it can replace those rules.

**2. Set the key in the right place.** Use the source from which your devices get their configuration. Devices on the Enterprise Admin Console's configuration ignore `autoModeRules` from the other sources, so for them you set it in the admin console.

**3. Test on one device.** Add a `hard_deny` rule for a harmless shell command, for instance `"Never run the logger command"`. Quit Claude Desktop, reopen it, and start a session in Auto mode. Then ask Claude to run the command and confirm that the classifier blocks it.